**Two map fields to replace: same fix for both?**

*I learned that maps don't work in Claude structured outputs. My recipe model has `nutrition` (always calories, protein, fat) and `tags_by_source` (keys differ each time). We have Python and TypeScript versions.*

They need different fixes, and the deciding question is whether you know the keys in advance. For `nutrition` you do, so spell them out: a nested Pydantic model in Python, or `z.object()` in TypeScript, with one field each for calories, protein, and fat. For `tags_by_source` you can't list them ahead of time, so make it an array in which every item holds a `key` and a `value`. Leaving either one as a `dict` or `z.record()` sends an object with empty `properties`, and Claude can only return `{}` for that.